**Going back to the old value for one test**

A result that runs a Claude API workload with a different thinking setting than the current setup (the baseline) needs some way to show what that difference buys. The method is to restore the baseline's thinking setting and measure on the eval. Differences in model, effort or fast mode are tested the same way, and caching is switched off once as well. All of these tests belong to the removal check of a measured latency search, where a changed sweep setting ranks as a kept change.